An agricultural co-op's engineer wants to build a crop-planning agent that works through a season's field data over several hours, and Claude Fable 5.2 (`claude-fable-5-2`) looks right for such long-running work. Before the project starts, a colleague mentions that the co-op's Anthropic account is still on an older zero-retention arrangement from years back.

That arrangement is legacy zero data retention, or Legacy ZDR, and it affects access. Claude Fable 5.2 requires 30-day data retention, so it isn't available under Legacy ZDR. The one exception is express authorization from Anthropic. Without that authorization, the co-op can't run its agent on Claude Fable 5.2 while it stays on Legacy ZDR. The engineer should settle the retention question first, checking the model-specific data retention requirements that Anthropic documents, before writing any agent code around this model.